**Access Transparency turned off: effect on the log**

Access Transparency's transparency log (beta) outlasts your organization's use of the feature. If you stop using Access Transparency, nothing is deleted, and the same endpoints keep the log readable and verifiable, so verification carries on as before. Enabling the feature again later continues that same log. Consistency proofs, which show that a newer checkpoint extends an older one, span the gap.